**Selecting a session in `/resume` on an SSH host**

Selecting an entry in the `/resume` list makes Claude Desktop copy the whole conversation from the SSH host to Claude Code's store on the device, before the user sends anything. The copy includes the conversation's subagent files and every `agent-*.jsonl` file in the same project folder, which Claude Desktop doesn't check. From the first message, the Claude Code engine on the host sends the earlier conversation, tool results included, to Amazon Bedrock. This applies on Amazon Bedrock with a Linux or macOS host and Claude Desktop 6.28899.6 or later.